A new engineer on a surf-forecast app assumes that the folder of instructions and scripts her team uploads for Claude disappears once each request finishes. She is sketching the system for her own understanding and wants to label that box correctly.

Those folders are Agent Skills, and the assumption does not match how Claude Platform treats them. Agent Skills are not covered by Zero Data Retention (ZDR) arrangements, and the feature is listed as not eligible for ZDR. Two kinds of data are involved: the Skill definitions and the execution data from running Skills. Anthropic retains both according to its standard data retention policy. The accurate label for her sketch is therefore "standard retention", applied to the uploaded forecast-formatting Skill and to the data from its runs. The API and data retention page gives ZDR eligibility across all features.